**Who is StubHub, and what does it use Claude for?**

StubHub is a large entertainment company based in North America. Anthropic's customer case study calls it the world's leading marketplace for live events, covering tickets to concerts, games and shows. The product listed for StubHub in that case study is the Claude Platform, and the company uses Claude to give customers instant support on ticketing problems. Anthropic's write-up says this support resolves complex ticketing issues in seconds, with better satisfaction scores and more efficient operations as the results.